**Implied price too high or too low: two checklists compared**

The dcf-model skill, part of the model-builder agent plugin in Anthropic's anthropics/financial-services repository, ships a DCF Model Troubleshooting Guide (TROUBLESHOOTING.md). Unreasonable valuation results are one of the three reasons it gives for opening the file, and the others are errors shown by recalc.py and a malfunctioning case selector. For a discounted cash flow (DCF) valuation that looks wrong, the guide has one four-item list for each direction of error. In the table, EV is enterprise value and WACC is the weighted average cost of capital.

| Subject | Implied price far too high | Implied price far too low |
|---|---|---|
| Terminal value | Check that it isn't more than 80% of EV | No item |
| Terminal growth | Verify that it is less than WACC | Consider whether it is too low |
| WACC | Appears in the terminal growth comparison | Check whether it is too high |
| Forecasts | Review whether growth assumptions are realistic, and consider whether margins are too optimistic | Review whether projections are too conservative |
| Net debt versus net cash | No item | Verify that it is correct |

Terminal growth appears on both lists, but the guide tests it differently. On the high side it must stay below WACC, while on the low side the question is whether it was set too low. Forecast assumptions are also examined in both directions, for optimism in one case and for conservatism in the other.

Two checks belong to one list only. The 80% limit on terminal value as a share of EV is listed for a price that is far too high, and the net debt versus net cash check is listed for a price that is far too low.